Fatima decides how much network access each of her company's agents may ever have. An operator offers to copy her private key onto the server that runs the agents so that updates go faster.

The `openshell-policy` quickstart in Anthropic's claude-quickstarts repository says no: the policy owner's signing key belongs on no machine that runs agents. In that reference for Claude Managed Agents on NVIDIA OpenShell, the key signs each ceiling, the `ceiling.yaml` file stating the most network access any session of one kind of agent may hold. Nothing in the quickstart accepts a ceiling that is unsigned or changed since signing, and the ceiling is the security boundary in both staging and production.

Fatima keeps the signing key off the agent hosts. The public keys trusted to sign ceilings are what go in `policy/signers.yaml`.